**Q: In my Claude Managed Agents app a person steers the agent turn by turn while it works. Do I still define an outcome?**

No, start that session with a conversational kickoff. Human-in-the-loop steering counts as interactive work in Claude Managed Agents, as does a chat surface. The conversational kickoff also covers agents that answer a stream of questions or requests, and you don't attach an outcome to each answer.

An outcome is the other way to kick off a session: you supply a rubric, and the harness grades the work and iterates against it. It is the default when the job produces one checkable deliverable, such as an artifact, a report, a PR or a dataset. If you later add a job whose whole point is one finished report, use an outcome for that session.